**Permissions in Claude's "Ask [Your Company Name]" project**

"Ask [Your Company Name]", the admin-configured project in Claude for searching company-wide sources, returns results that follow each user's own permissions in every connected tool. There is one exception. When a custom connector has been set up with a shared credential, such as an API key, individual permissions do not determine the results from it: everyone sees whatever that credential can access.